**Code review: a networking change that won't clear the error**

*Pull request summary:* A script in our Claude Managed Agents cloud sandbox, which uses `limited` networking, calls the Claude API with a valid key and gets a 403 reading `Access restricted by network policy. Contact IT Administrator.` This change adds hostnames to `allowed_hosts`. If that fails, a follow-up will switch the environment to `unrestricted`.

*Reviewer comments (changes requested):*

1. **The host list is the wrong tool here.** Managed Agents is in beta (header `managed-agents-2026-04-01`), and code in a `limited` cloud sandbox can't make every Claude API call. The quoted text is what the API returns for restricted 403 calls that have no more specific vault or memory message. The Claude API itself is refusing the request, so new entries in `allowed_hosts` change nothing. The same is true of that setting under its other spellings: `allowedHosts` in Java and PHP, and `AllowedHosts` in C# and Go.

2. **Please drop the `unrestricted` follow-up.** Under `unrestricted` networking, anything in the sandbox can leave it. That warning stands even when a restriction message ends by suggesting a sandbox with full or unrestricted network access.

3. **Move the call instead.** The fix for these 400 and 403 restriction errors is to make the request from outside the sandbox.

4. **One kind of 403 does point at networking.** If the error had named a blocked host, it would be a different error from the Claude API restriction messages, and the right step would be to check which hosts the environment allows. The message in this pull request names no host, so that step doesn't apply.